Marisol administers internal developer tooling at Acme Corp. Her team runs a Model Context Protocol (MCP) server at `mcp.acme-corp.internal` and distributes another from the company's own package registry:

```
npx -y @acme/mcp --registry https://artifactory.acme-corp.internal/npm
```

She would like colleagues to discover both, and considers listing them in the official MCP Registry (currently in preview). Neither qualifies. The MCP Registry does not support private servers, meaning servers that only a narrow set of users can reach. A server on a private network and a package on a private package registry are both private in this sense. The recommended route is for Marisol to host her own private MCP registry and add the two servers there.